**Did my request get routed to the wrong platform?**

*Slightly alarmed. Everything in our setup says Microsoft Foundry, but this 400 names a different product:*

```text
The `fallbacks` parameter is not supported for Azure AI Foundry requests.
```

The wording doesn't point to a routing mistake. "Azure AI Foundry" is simply another name that this message uses for Microsoft Foundry, so the error describes the platform you're on.

What it's telling you is that your Claude request set `fallbacks`, the field for server-side fallback. That beta feature has the API retry a refused request on another model, and it's unavailable on Microsoft Foundry. The response is an `invalid_request_error`. Drop the field, then cover refusals with client-side fallback or your own retry logic.